DNS changes at a regional credit-scoring startup go through a slow ticket process. The team proved control of `example.com` when it launched login with Claude accounts. Now it's adding a callback address at `auth.example.com`, and an engineer has drafted two tickets: one to prove the subdomain and one to renew the original proof each year.

Both tickets can be closed. For Sign in with Claude OAuth apps, a proven domain covers itself and its subdomains, so `example.com` already covers `auth.example.com`. A proven domain also stays proven.

Proof is the step in which you add the TXT record that the Claude Console gives you to your DNS and click **Check** until the domain reads **Proven**. A DNS change can take up to 48 hours to take effect. Sign in with Claude is a Beta Service, so its behavior can change.